The prefix check on Claude Haiku 5.5 stays active for thinking blocks already in the history even when the current request turns thinking off. This Claude API check tests whether the conversation before each replayed block was edited. In an observed case, an edited history was sent with only the beta header and this setting:

```
thinking: {"type": "disabled"}
```

The response listed `thinking_mismatch_allowed`, the record-only entry for a block that failed the check.